**Can I paste our database URL straight from the Helm values into the backup command?** *First time upgrading self-hosted Claude Managed Agents on Kubernetes, running `pg_dump` from my laptop.*

Nearly, but pick the right setting and make two edits. Open the server values file, `cma-server-values.yaml`, and look for `migrate.database.url`. That value wins when it's set. Fall back to `database.url` only when it isn't.

First edit: remove any password from the string, because the command asks for it at a prompt. A default install keeps that password in the `cma-server-db` Secret.

Second edit: if the string includes a certificate path, change it to point at a copy on the machine that runs the backup, which here is your laptop. The result is what you pass to `pg_dump -d`.